Holding data and reading data are separate things in this arrangement. A company can keep a workspace's Sealed Safety Data in a Google Cloud Storage bucket under its own cloud account and still have no one on its team who can read that data. The feature that works this way is customer-owned storage, which belongs to Anthropic's Enterprise Frontier Safeguards (EFS) and is in beta along with the rest of EFS.